**Which Skill Fits the Question? A Decision Guide for Store Manager for Horoshop by MakeBox**

Store Manager for Horoshop by MakeBox is a Claude marketplace plugin for sellers with a Horoshop (Хорошоп) online store. The skills named in its listing include check-catalog, check-payments, connect-horoshop, control-stock, import-price-list and manage-catalog. The first four answer questions about the state of the store, and this guide matches each to its situation.

**You need to know which unpaid orders have been paid.** Choose check-payments. It takes a bank statement, or a list of payments that you supply, and compares it with unpaid Horoshop orders. Orders confirmed as paid are marked that way after you approve. Listed trigger phrases include "check payments" and "звір оплати".

**You need to decide what to buy.** Choose control-stock. Working from recent orders and current stock, it identifies products that are running out, products already sold out and products that are not selling, and it prepares a purchase list. "What to reorder" and "що закінчується" are among its triggers.

**You suspect errors in the product listings.** Choose check-catalog, which audits without changing anything. It looks for zero prices, wrong old prices and discounts, sold-out products still on display, and products missing photos, a description or SEO (search engine optimization).

**You are unsure whether the plugin is working.** Choose connect-horoshop. It checks that the plugin is active and that the store is connected. It also explains how to add or replace the store connection, and what a connector error means.